Restarting the client is how changes to a Model Context Protocol (MCP) integration get tested. It applies both to configuration changes and to server code changes. For server code changes in Claude Desktop, the restart must be complete: fully quit the app and reopen it, because closing the window is not enough. For quick iteration during development, use the MCP Inspector, the interactive testing UI for MCP servers.